**I'd like Claude to set up a fresh project box for me: install packages, run the test suite, tidy some files. Which Claude API feature covers that?**

The bash tool covers all three jobs. It lets Claude request shell commands that your application runs in a persistent bash session. Its typical uses fall into four groups:

- Environment setup: installing packages and configuring environments.
- Development workflows: running build commands, tests and development tools.
- System automation: running scripts, managing files and automating tasks.
- Data processing: processing files, running analysis scripts and managing datasets.

Your list maps to the first three. Because it's a client tool, Claude only names each command, and your application executes it and returns the output in a `tool_result` block.